**Getting a Claude design into Canva, Gamma, or Miro**

A user who made a design with Claude and wants to continue in Canva, Gamma, or Miro can send it there from Claude Desktop on third-party (3P), starting with version 20.10192.0. The user opens the design, clicks **Export**, and picks the app under **Send to**. If a supported app is missing from that list, two conditions are worth checking: the app's connector must be set up for the user, and the user must not have turned it off. Decks can't be sent this way.